**The "Share project" button in Claude**

"Share project" appears to the right of the project name when you open a project on a Claude Team or Enterprise plan. After clicking it, add individual members by name or email address, or copy and paste a list of email addresses for bulk sharing. Select a permission level for each member, either "Can view" or "Can edit," and click "Share" to send invitations. Sharing is unavailable if your admin has turned it off.